Each coding session at Greta's engineering consultancy needs more than a job on the cluster: her launch script also creates an object that holds a credential. She planned to create everything in one command and print whatever error comes back.

Her script is the `spawn-runner` hook, which the orchestrator runs to start runners on demand in Claude Code self-hosted environments (public beta on Team and Enterprise plans). Extra objects follow the same pattern as the workload. Greta names each one after the order ID in `CLAUDE_RUNNER_ORDER_ID`, gives each its own command, and treats each already-exists answer as success, since it signals a redelivery of the same request. What the hook prints to stdout or stderr appears in the orchestrator's log, so for the object that holds a secret she prints a fixed message in place of the command's output.